Two dates marked a turnover in the Opus line on the Claude Platform in mid-2025. June 30, 2025 brought the deprecation announcement for Claude Opus 3. May 22, 2025, the earlier date, brought the launch of a pair of models capable of extended thinking. That pair was Claude Opus 4 and Claude Sonnet 4.